**My Claude browser agent hits a page with an endless spinner and all it can do is take another screenshot. Is there a better way for it to find out what broke?**

Yes. The Claude API's browser use tool (`browser_toolset_20260801`) has two optional members meant for this: `read_network`, which returns a tab's network requests, and `read_console`, which returns its console entries. With them, Claude can diagnose a misbehaving page without repeated screenshots. A failed request behind your spinner shows up in the network lines, and a script error behind an unresponsive button shows up in the console lines.

Both are off by default. Enable them only when your browser automation can supply those logs and the task needs them, for example with `"configs": {"read_network": {"enabled": true}}` on the toolset entry.